To be tidy, the developer of a car-rental assistant answers every request from her Claude agent, even refused ones: for those, her code sends back the text "refund not permitted" as the output.

Claude Managed Agents expects something different. The refund function is a custom tool, one that her application runs, and each call arrives as an `agent.custom_tool_use` event. Its `evaluated_permission` field decides what she does:

- `allow`: run the refund and send a `user.custom_tool_result`.
- `ask`: send a `user.tool_confirmation`, run the refund only after approving it, then send the result.
- A denied call: don't run it, and send no result for it.

Her courtesy reply for refused calls therefore has to go. On Amazon Bedrock and on a self-hosted Claude Managed Agents server, the field appears only when at least one of the agent's custom tools sets `permission_policy`.